A 400 error appears in an insurance-claims assistant right after a photo damage assessment completes. The cause is a small optimization: once the assessment is done, the app leaves that tool out of `tools` because no more assessments are expected.

The assessment ran through async tools on the Claude Messages API, meaning the app answered the call with a `tool_result` whose `status` was `"running"` and sent the outcome later. After that, the tool's definition must stay in every later request of the conversation, even once the call has ended. Otherwise the request returns a 400 error.

Restore the definition in `tools` for the rest of the conversation. If the aim was to prevent a repeat assessment, keep the definition and withdraw the tool with a `tool_removal` block (mid-conversation tool changes, in beta), or, on a model without them, answer further calls with a `failed` result.